**Q: In the enteroendocrine scRNA-seq example from Anthropic's bio-research plugin, the advice was just to drop the project, wasn't it?**

No. The risk assessment skill shows the project being reworked with three mitigations. First, the question is reframed to study known but poorly characterized cells, which brings the risk score down from 5 to 3 on a scale where 1 is very likely and 5 is very unlikely. Second, the work moves from intestine to liver, cutting the validation timeline from 30 months to 18. Third, spatial transcriptomics is added alongside single-cell RNA sequencing (scRNA-seq), which supplies an earlier validation checkpoint at 16 months. The original plan had been flagged because it carried two risk-5 assumptions at 24+ months.